**I'm reviewing a teammate's IAM change on our Claude encryption key. How do I tell whether the Anthropic member is the real one?**

Compare it character by character with the one address to use when granting Anthropic access for customer-managed encryption keys (CMEK) on Google Cloud KMS:

```text
anthropic-cmek-client-us@gcp-anthropic-cmek-clients.iam.gserviceaccount.com
```

Reject any other address, and never accept one that came by email or chat. If the change uses gcloud, the `--member` flag should show the same address with a `serviceAccount:` prefix:

```bash
--member="serviceAccount:anthropic-cmek-client-us@gcp-anthropic-cmek-clients.iam.gserviceaccount.com"
```

In the Google Cloud console, the plain address goes in the **New principals** field of the **Grant access** dialog.